A `session.error` event in Claude Managed Agents (beta) reports that something the session depends on has failed, such as the model, an MCP server, credentials or billing. It arrives on the stream of the failing thread. The event doesn't by itself end a workflow run, which is the execution of a program that the agent wrote to run many agents. The run ends with `program_error` if two things follow: the failure makes one of the run's threads fail, and the workflow lets that end the run.